The rule's page is where a Claude Tag channel rule, which attaches bundles to Slack channels by name pattern, is viewed and managed. Every rule has a row on the **Channels** tab that opens this page. It lists the bundles on the rule and offers an Owner **Add bundle**. Its **Matching channels** section shows which channels from the **Channels** tab have names fitting the pattern. An Owner removes the rule by opening the page's **⋮** menu and choosing **Delete rule**.